Lowering cost while keeping accuracy steady is an aim that has to survive a restart of an eval hill-climb on a Claude-powered app. Left unrecorded, a session picked up later might default to pushing the score upward without saying so. Writing the aim to the loop's state file prevents that. It goes under the `goal` key of `_state.json`, shown here next to `approve_each_round`:

```json
"approve_each_round": false,
"goal": {"target": "cost_usd", "direction": "lower", "hold": ["accuracy"]}
```